**One-page briefing for an engineering lead: Claude citations**

*Problem addressed.* When a model answers from supplied documents, readers have trouble confirming where each statement came from. With the Claude API's citations feature enabled, the reply includes the exact passages that back each claim. A team can trace sources, verify answers and display the passages to its own users.

*Maturity and platforms.* The feature is stable everywhere it is offered:

- Claude API
- Amazon Bedrock
- Amazon Bedrock (bedrock-runtime)
- Claude Platform on AWS
- Claude Models on Google Cloud (Anthropic managed)
- Claude Models on Google Cloud (Google managed)
- Microsoft Foundry

*Data retention.* Citations is eligible for zero data retention (ZDR). Restrictions apply to Covered Models, so the eligibility is not unconditional.

*Model coverage.* All active models work with it. Supported identifiers include these, grouped by name:

| Family | Identifiers |
|---|---|
| Fable | `claude-fable-5-1`, `claude-fable-5` |
| Mythos | `claude-mythos-5-1`, `claude-mythos-5`, `claude-mythos-preview` |
| Opus | `claude-opus-5-5`, `claude-opus-5`, `claude-opus-4-8`, `claude-opus-4-7`, `claude-opus-4-6` |
| Sonnet | `claude-sonnet-5-5`, `claude-sonnet-5`, `claude-sonnet-4-6` |

*Cost.* Each citation's quoted passage arrives in a field named `cited_text`, and that field is excluded from the output token count. A product whose prompt currently asks Claude to write out direct quotes might therefore spend less after moving to the feature. Treat that as a possibility to measure, because enabling citations also adds slightly to input tokens through system prompt additions and document chunking.